`GetAudioRawdataHelper()` returns the helper through which a bot subscribes to raw Zoom meeting audio in "Transcription Bot (Linux)", a guide in the partner-built Zoom plugin for Claude. It is called after `StartRawRecording()` succeeds. The code checks that the helper is not null, then subscribes with a new `TranscriptionAudioDelegate`, the guide's class that receives audio and sends it to the transcription service.

```cpp
auto* audio_helper = GetAudioRawdataHelper();
if (!audio_helper) {
    std::cerr << "[ERROR] Failed to get audio helper" << std::endl;
    return;
}

SDKError audio_err = audio_helper->subscribe(new TranscriptionAudioDelegate());
```